# Plugin server lists in Claude Desktop on 3P: what they control

A plugin can declare remote MCP servers in its `.mcp.json` file, and Claude Desktop on 3P (third-party) shows each one as a connector. Administrators decide which of these plugin servers sessions connect to with two settings, `allowedPluginMcpServers` and `deniedPluginMcpServers`. A server that the lists keep out is also closed to sign-in, so users can't sign in to it.

Three properties of the lists determine how far that control reaches.

**Scope of an entry.** An entry that has no path covers the whole host. This matters on a gateway that many MCP servers share, because a host-only entry applies to all of them. On such a gateway, enter each server's whole address.

**What gets matched.** Both lists are compared against the server's own `url`. They don't examine the hosts that receive OAuth sign-in, registration, and token requests. Those requests can be pointed at other hosts, either by the server's OAuth metadata or by the plugin's `.mcp.json` file. An address that passes the lists therefore says nothing about where the OAuth traffic goes.

**What a block changes.** After an administrator blocks a server or removes its plugin, new sessions don't connect to it. Sign-ins that users made earlier are a separate matter: they remain on the users' devices and aren't revoked. The way to end them is to revoke them at the server's authorization server.